**Q: I'm the IT admin who got handed our Claude Desktop rollout. We're on Google Cloud and used to call it Vertex AI. Can the desktop app use Claude there, and how do I pick how people log in?**

Yes. IT administrators can deploy Claude Desktop on 3P so that it uses Claude models on Google Cloud's Agent Platform, which is the current name for what was Vertex AI. The app supports several authentication approaches, and two questions decide which one fits. First, do your users have Google identities? Second, do you need per-user attribution in Cloud Audit Logs? The options are a service-account key, in-app Google sign-in, in-app Workforce Identity sign-in and a credential helper. Organizations that already run an LLM proxy use the gateway provider instead of Google Cloud's Agent Platform.